**Briefing: Notion's External Agents, three weeks after launch**

*What it is.* External Agents is a feature of Notion, the collaborative AI workspace. Notion built it on Claude Managed Agents, Anthropic's suite of composable APIs for building and deploying agents at scale. The figures below come from a Q&A between Anthropic and Notion product manager Eric Liu.

*Why Claude.* Liu said Notion wants "to be the best collaboration platform for agents and teams," and that a key part of that mission is having the best agents work natively in Notion. He placed Claude at the top of that list, calling it "the number one external agent people wanted to use in Notion."

*Adoption.* Three weeks after the launch, customers had created about 18,000 Claude agents. By Liu's count, those agents had done about 140,000 steps. He said Notion was pleasantly surprised by the speed of the ramp-up, which came with very little marketing.

*How the agents were used.* At the same three-week point, 90% of turns with Claude agents were automations rather than direct chat, according to Liu. An automation here is agent activity started by a trigger, and he named three kinds:

- a trigger on a Notion page
- a Slack message
- a scheduled run

Liu said the wrapper Notion built around Claude for automations was what resonated with customers. The top workspaces, he added, used the feature for multiplayer workflows, with three or four agents running dozens of threads per day, mainly through automations.